One identifier links a search tool call to the results that answer it in the Claude Messages API. It appears first as the `id` of the call in the assistant turn and again as `tool_use_id` on the `tool_result` in the following user turn. Holding it in a variable keeps the two values identical in Python SDK code. The call itself is expressed with `ToolUseBlockParam`, imported from `anthropic.types`.

```python
from anthropic.types import (
    SearchResultBlockParam, TextBlockParam, ToolResultBlockParam, ToolUseBlockParam,
)

call_id = "toolu_01A09q90qw90lq917835lq9"

call = ToolUseBlockParam(
    type="tool_use",
    id=call_id,
    name="search_knowledge_base",
    input={"query": "Acme Dashboard pricing plans"},
)
answer = ToolResultBlockParam(
    type="tool_result",
    tool_use_id=call_id,
    content=[SearchResultBlockParam(
        type="search_result",
        source="https://docs.company.com/pricing",
        title="Pricing Plans",
        content=[TextBlockParam(type="text", text="The Starter plan is $10 per user per month.")],
        citations={"enabled": True},
    )],
)
```